A file called `con.md` or `prn`, a name containing a colon, a name ending in a dot or a space, or a pair such as `Notes.md` and `notes.md` will each halt validation of a plugin submitted to the Claude plugin directory. File and folder names must work on Windows as well as macOS, and `con.md` and `prn` are Windows device names. No report of findings is produced in this case. The developer portal's submission form displays only **Couldn’t validate that repository**.